**I'm fairly new to the Anthropic Python SDK. Could someone show me how to continue a web search request that stops with `pause_turn`?**

The `pause_turn` stop reason means the Claude API paused its server-side tool loop partway through a turn. Check for it, then resend the user message followed by the paused content as an assistant message, keeping the tools identical:

```python
client = anthropic.Anthropic()

user_msg = {"role": "user", "content": "Research recent progress in battery recycling"}
tools = [{"type": "web_search_20250305", "name": "web_search", "max_uses": 10}]

response = client.messages.create(
    model="claude-opus-5-6",
    max_tokens=4096,
    messages=[user_msg],
    tools=tools,
)

if response.stop_reason == "pause_turn":
    continuation = client.messages.create(
        model="claude-opus-5-6",
        max_tokens=4096,
        messages=[user_msg, {"role": "assistant", "content": response.content}],
        tools=tools,
    )
    print(continuation)
else:
    print(response)
```

This handles a single pause. The continuation can pause as well, so check its `stop_reason` too.